Sponsors and Core Maintainers who want to know the rough consensus on an MCP authorization proposal can find it in meeting notes. Authors of SEPs, the proposals that pass through the SEP process, find use-case catalogues, recommendations, and problem statements on SEP pull requests and in `#auth-ig` Discord threads. Both come from the Model Context Protocol's Authorization Interest Group, where SEPs, ext-auth drafts, demos, and reference implementations are shown in threads and on the call, ahead of and during that process.